Two models made up the starting lineup when Anthropic announced general availability of Claude hosted on Azure in Microsoft Foundry. Developers could reach them through the Messages API with core capabilities such as prompt caching and extended thinking, which is less than the full set of API features. The two were Claude Opus 4.8 and Claude Haiku 4.5.